An engineer at a translation marketplace is writing setup instructions for supplying the company's own encryption key to Claude. One team uses Claude Platform on AWS, the other uses Claude Models on Google Cloud (Anthropic managed), and he hopes that one set of steps will serve both.

The feature is customer-managed encryption keys (CMEK). On both platforms the Admin API handles them at the same path, `/v1/organizations/external_keys`, but the steps diverge.

On Claude Platform on AWS, the operations are register, get, list, update and delete. A key is validated when it is attached to a workspace.

On Claude Models on Google Cloud (Anthropic managed), the operations are create, get, list, update and delete. Verifying and attaching the key follow the procedure for setting up CMEK with Google Cloud KMS.

His instructions need two branches, each using its platform's base URL and credentials.